`/regulatory-legal:policy-redraft` belongs to the regulatory-legal plugin in Anthropic's Claude for Legal repository. It produces a marked-up policy redraft that closes a gap, and the result is a proposal for the policy owner's review. A neighboring command, `/regulatory-legal:comments`, is a tracker: it reviews open NPRM comment periods and their deadlines, where NPRM stands for notice of proposed rulemaking.